**Q: Where did the idea for Kodif come from? Did the founders have any background in support automation?**

They did. According to Anthropic's case study on Kodif, a support automation platform that uses Claude in Amazon Bedrock, the founders had built Uber's customer service automation platform, which saved Uber an estimated $5-6 billion annually. From that experience they saw an opportunity to use AI to turn support from a necessary expense into a strategic asset. Co-founder and CEO Chyngyz Dzhumanazarov described the habit they wanted to change: "Most companies consider customer support a necessary evil and try to solve challenges by throwing more people at the problem rather than investing in technology."